Teams on a cloud provider cannot start Claude Code cloud sessions, since those need a claude.ai subscription sign-in, so a CI integration takes their place. A team on Claude Platform on AWS uses GitLab CI/CD, as that provider has no GitHub Actions support for Claude Code. Teams on Microsoft Foundry, Amazon Bedrock, or Google Cloud (Google managed) can pick between GitLab CI/CD and GitHub Actions.